A backend developer at a hotel chain has built a gateway that lets Claude look up bookings. Her code accepts any request whose token carries a valid signature from Anthropic, and she assumes that this limits access to her company.

It doesn't. With Claude Tag's Federated agent access, one issuer serves every Claude Tag organization, so the issuer and signature on the identity token prove only that Anthropic issued it. Her gateway needs two checks. First, the `iss` claim must match this value exactly, including the `/agents` path:

```text
https://identity.anthropic.com/agents
```

Second, the gateway must always check the subject (`sub`), which names one agent in one organization, or the `tenant` claim. Either one ties the token to her organization. Her organization's **Subject prefix**, shown in the **Connect a gateway** dialog, is the start of every one of its agents' subjects.